After prototyping a game-dialogue editor directly on the Claude API, a studio plans to move it to the cloud account its publisher provides, which could be at Amazon, Google or Microsoft. The editor shows dialogue trees as Claude writes them into a tool call, and the lead wonders whether that survives the move.

The editor relies on fine-grained tool streaming, which sends tool input without server-side buffering or validation. It is stable on all of these platforms:

- Claude API
- Amazon Bedrock, including bedrock-runtime
- Claude Platform on AWS
- Claude Models on Google Cloud, Anthropic managed and Google managed
- Microsoft Foundry

The feature is turned on by setting `eager_input_streaming` to `true` on the user-defined tool and streaming the request, using a supported model such as claude-opus-5-6. The editor has to keep handling partial or invalid JSON.